The newest snapshot of a note saved by a build-pipeline agent contains a package registry token, and the developer goes straight to scrubbing it. That order doesn't work.

In Claude Managed Agents memory stores (beta), every change to a memory creates a memory version, and redaction removes a version's content while keeping its audit trail. A version that is the current head of a live memory cannot be redacted. It must first become history, either by writing a new version of the memory or by deleting the memory. The Python sequence below rewrites the note, then redacts the former head, whose ID is in `version_id`:

```python
client.beta.memory_stores.memories.update(
    mem.id,
    memory_store_id=store.id,
    content="Publish packages from the release branch.",
)
client.beta.memory_stores.memory_versions.redact(
    version_id,
    memory_store_id=store.id,
)
```

Deleting the memory alone isn't enough, because deletion leaves its versions in the store.